**Writing a customer policy by workspace or by agent**

A customer may want only some of its Claude Managed Agents to reach your MCP server. The workload authorization grant, a beta JWT, offers two IDs to narrow access with. One, such as `wrkspc_01JwQvzr7rXLA5AGx3HKfFUJ`, identifies the workspace where the session runs. The other identifies the calling agent, with an exception: calls from an inline agent or an outcome evaluation show the session's agent. These IDs arrive in the `workspace` and `agent_id` claims respectively.